**`to_display` and `to_screenshot`: when to call each**

`to_display()` and `to_screenshot()` (`toDisplay()` and `toScreenshot()` in TypeScript) are helpers you write in a driver for the beta computer toolset, which runs Claude's computer use tool from the Python or TypeScript SDK. They are needed when screenshots and the display differ in size. Apply `to_display()` to each `coordinate` and `start_coordinate` before acting, and `to_screenshot()` to what `cursor_position` reports. A `zoom` `region` takes the same factor. Clicks or scrolls without a `coordinate` happen at the cursor, so skip conversion there.

```python
def to_screenshot(x: int, y: int) -> tuple[int, int]:
    width, height = DISPLAY_SIZE  # e.g. (2560, 1440); SCREENSHOT_SIZE e.g. (1280, 720)
    return x * SCREENSHOT_SIZE[0] // width, y * SCREENSHOT_SIZE[1] // height
```